A freelance automation consultant, Tomás, has clients running different Claude models and wants to know whether one set of advice covers all of them. Anthropic's May 13, 2026 guide, "Best practices for computer and browser use with Claude", states its scope directly: the recommendations apply to the Claude 4.6 family (Opus 4.6, Sonnet 4.6 and Haiku 4.5) and to Claude Opus 4.7, unless otherwise noted. Where advice for the 4.6 family differs from advice for Opus 4.7, the guide calls it out inline, so Tomás should watch for those notes when a client runs Opus 4.7. Anthropic also says the findings come from its internal experimentation and may be updated as new models and techniques emerge. For a model outside that list, Tomás has no assurance from the guide that the same advice holds.